**Question:** We're weighing a move of our PDF-heavy agent to Azure. It leans on the Files API and the one-hour prompt cache. Did Claude in Microsoft Foundry include those at release?

**Answer:** Yes, both were there. Claude in Microsoft Foundry, which brought Claude models to Azure customers, launched on November 18, 2025 with access to the full Messages API. The features named at launch were:

- extended thinking
- prompt caching, in both the 5-minute and 1-hour durations
- PDF support
- the Files API
- Agent Skills
- tool use

Your three dependencies, PDFs, the Files API and 1-hour caching, all appear on that list. For the move itself, plan around the fact that the launch used Azure billing and OAuth authentication.